# Why one error stops a Claude Approvals policy file

Claude Approvals is a check on GitHub pull requests that reports who still has to approve. It takes its rules from a policy file, which for a repository's root sits at `.claude/approvals.yml` on the default branch with `version: 1`. When Approvals can't accept something in that file, it reports a refusal. A single refusal makes the whole policy file unusable, so each one has to be fixed, however small it looks.

Refusal messages are recognized by their opening words. Three of them concern the file's syntax, its keys and the names that it refers to.

**Syntax.** "this is not YAML" comes with a line number. Near that line, look for a quote or a bracket that never closes, or for a tab. Indentation in the file is made with spaces.

**Keys.** "no key of this name is read at this place" has two things to check. One is the spelling of the key. The other is its level: compare it with the list of top-level keys and the list of rule keys to see where it belongs.

**Names.** "this names no fact and no usable classifier" means that Approvals couldn't match a name to either kind of thing. Compare the name with the facts that policies can use. If it has the form `repo/<name>`, confirm that `.claude/classifiers/<name>/def.yml` loads. That path can be beside the policy file or in a directory above it. For `repo/change_risk`, the file to check is:

```
.claude/classifiers/change_risk/def.yml
```

When the faulty copy is the pull request's own, the check is titled **This change breaks a policy file**, and the messages are under **Policy files in this change** in the check's summary.